**Support reply: moving a Claude Mythos 5.1 agent to a cloud platform**

*The ticket.* "Our Claude Managed Agents agent uses Claude Mythos 5.1 on the Claude API with `inference_geo` pinned to `"us"`. Can we keep data residency if we move it to AWS or Google Cloud?"

*The reply.* Neither cloud platform lists that exact combination, and the reason differs for each.

Data residency, meaning control over where inference runs (inference geo) and where data is stored at rest (workspace geo), is available for select models as follows. The Claude API and Claude Platform on AWS both offer it through the Messages API and Managed Agents. Claude Models on Google Cloud (Anthropic managed) offers it through the Messages API and nothing else.

**On Claude Platform on AWS the gap is the model.** Its list has no Mythos entry, so Claude Mythos 5.2, Mythos 5.1 and Mythos 5 are all absent. You could keep the agent by switching to a listed model such as Claude Fable 5.1. Sessions would then run with workspace geo `"us"`, a value you cannot configure on that platform.

**On the Anthropic-managed Google Cloud platform the gap is the API.** Claude Mythos 5.2, Mythos 5.1 and Mythos 5 are supported there, but you would need to call the Messages API instead of running an agent. That platform also locks more than AWS does. AWS removes control of workspace geo, while Google Cloud (Anthropic managed) removes control of workspace geo and of the workspace's inference geo settings.

To keep both Claude Mythos 5.1 and Managed Agents with data residency, remain on the Claude API.